**Counting the Message Batches on page two, synchronously**

How many batches sit on the second page of a Message Batches listing? With the synchronous client of the Anthropic Python SDK, the answer takes three steps: fetch the first page, check that another exists, then fetch it and measure its items.

```python
from anthropic import Anthropic

client = Anthropic()

first_page = client.messages.batches.list(limit=20)
if first_page.has_next_page():
    next_page = first_page.get_next_page()
    print(f"number of items on the next page: {len(next_page.data)}")
```

The check is `has_next_page()`, the fetch is `get_next_page()`, and `.data` holds the items. An async version puts `await` before the list call and before `get_next_page()`.